Priya runs support tooling for a furniture retailer. She has a bot that answers questions from internal manuals, and she checks its replies by pasting them into a spreadsheet beside the right answers. That takes a full afternoon each time.

The Claude Cookbook guide "Retrieval augmented generation" (published July 2, 2024) automates this with an end-to-end evaluation. Retrieval Augmented Generation (RAG) lets Claude answer from a company's own documents. A judge model compares each Generated Answer, which the RAG system produced, with a reference Correct Answer, and returns a verdict in this shape:

```xml
<content>
<explanation>...</explanation>
<is_correct>true</is_correct>
</content>
```

The `is_correct` value is `true` or `false`, and `explanation` holds the reasoning. The recorded run used Claude 3.5 Sonnet as judge and Claude 3 Haiku for generation, so absolute scores will differ on current models.